**Q: `client.beta.sessions.events.send` went through, but where's Claude's answer? I just want to print what the managed agent wrote.**

Look on the session's event stream. In Claude Managed Agents (beta, header `managed-agents-2026-04-01`), the agent's replies arrive there as `agent.message` events. Each one has a `content` list of blocks, so loop over it and print `block.text` for every block whose `type` is `"text"`. In Python:

```python
with client.beta.sessions.events.stream(session_id) as stream:
    # send your user.message here, after the stream is open
    for event in stream:
        if event.type == "agent.message":
            for block in event.content:
                if block.type == "text":
                    print(block.text)
```

Open the stream before you send the message, as the comment marks. A full client also handles `session.status_idle` and `session.status_terminated` so that it knows when to leave the loop.